# Skills Versus CLAUDE.md in Directories Added with `--add-dir`

The `--add-dir` flag gives a Claude Code session additional directories. Two releases taught Claude Code, Anthropic's terminal coding tool, to load two kinds of content from those directories, under different conditions.

| | `CLAUDE.md` files | Skills |
|---|---|---|
| Release | 2.1.20 | 2.1.32 |
| What is loaded from the added directory | `CLAUDE.md` files | Skills defined in `.claude/skills/` |
| Condition | Requires `CLAUDE_CODE_ADDITIONAL_DIRECTORIES_CLAUDE_MD=1` | Loaded automatically |

The `CLAUDE.md` support came first, and it is opt-in. Version 2.1.20 made it depend on an environment variable, so both the variable and the flag are needed:

```bash
CLAUDE_CODE_ADDITIONAL_DIRECTORIES_CLAUDE_MD=1 claude --add-dir <directory>
```

Skills followed in version 2.1.32, which started loading any skills defined in `.claude/skills/` within an additional directory automatically:

```bash
claude --add-dir <directory>
```

That release also changed how much skill text fits. The skill character budget, which limits how much of the skill descriptions can be shown before truncation, was made to scale with the context window at 2% of context. Users with larger context windows can therefore see more skill descriptions without truncation.

Another change in 2.1.32 concerns what Claude retains. With that release, which also made Claude Opus 4.6 available, Claude in Claude Code began recording and recalling memories automatically as it works. Memories and added-directory skills were both described as automatic in 2.1.32, while `CLAUDE.md` loading from added directories was introduced in 2.1.20 behind a variable.